A lecture hall runs a custom meeting app on the computer attached to its motorized camera. Remote students sometimes ask to steer that camera, and the university's AV programmer needs the app to notice each request and say yes or no.

In the Zoom Meeting SDK, incoming camera control requests arrive in `onCameraControlRequestReceived`, a callback of `IMeetingVideoCtrlEvent`. It carries the `userId`, the request type and a handler for replying. The Zoom plugin's Windows Meeting SDK guide covers two types. For `CameraControlRequestType_RequestControl`, someone wants to control the local camera, and the app answers with `pHandler->Approve()` or `pHandler->Decline()`. `CameraControlRequestType_GiveUpControl` means that the user released control of the local camera.

```cpp
void onCameraControlRequestReceived(
    unsigned int userId,
    CameraControlRequestType requestType,
    ICameraControlRequestHandler* pHandler) override
{
    if (requestType == CameraControlRequestType_RequestControl) {
        pHandler->Approve();  // or pHandler->Decline();
    } else if (requestType == CameraControlRequestType_GiveUpControl) {
        // User released control of our camera
    }
}
```